# Decision guide: which cloud account to link for your Claude platform

Organizations approved for an Anthropic program, such as the Cyber Verification Program, use linked cloud accounts to have that program apply in their cloud. A link proves that you administer the account. To pick what to link, start from the platform where you call Claude.

**You call Claude through Amazon Bedrock or Claude Platform on AWS.** Link the AWS account. Both of those platforms come under an AWS account link. The exception is Enterprise Frontier Safeguards or zero data retention on Amazon Bedrock, where the link starts from AWS.

**You call Claude Models on Google Cloud.** Link the Google Cloud project. It makes no difference to this choice whether you use Claude Models on Google Cloud (Anthropic managed) or Claude Models on Google Cloud (Google managed), since a project link covers the two of them in that project.

**You call Claude in Microsoft Foundry.** Link the Azure subscription, whose link covers that platform alone. One case differs: when your own customers use Claude through your product on Claude in Microsoft Foundry, leave the subscription unlinked, because your Anthropic account team links your Foundry organization instead.

**You use several clouds.** Link an account of the matching kind on each cloud where the program should apply. The default limit is 10 accounts on each cloud, shared among organizations that are linked together in the Verification Portal, where programs are requested.

Programs that you already hold can apply as soon as an account is linked, so choose only accounts that should have them. Check also that the platform offers the program.